The sign-in screen of a language-exchange website already works, and its developer has a ticket that reads only "let visitors use their Claude account here." She needs to turn that into tasks.

Sign in with Claude, currently in beta, covers sign-in from a product's own pages. The visible piece is a Claude sign-in button on the login page. Behind it, the app does three things for each click:

1. It sends the user to Claude.
2. It exchanges the code that comes back for an ID token, the signed token holding the details that the user approved.
3. It finds the user's existing account, or creates one.

The third task serves both returning members and first-time visitors, so one button handles sign-up and sign-in for the site.